The "Availability" value that Anthropic gives each Claude Code and Cowork feature, for Claude Enterprise organizations with the HIPAA configuration applied, takes one of three forms. "Available" means members can use the feature with no action from an Owner, although a feature inside Cowork or the Code tab becomes available only after an Owner turns on Cowork or the Code tab. "Off until an Owner turns it on" means off by default, with an Owner able to enable it in Organization settings. "Not available" means the feature is off and no setting turns it on.